# Testing an MCP server in Claude: why it happens in production

A developer with a running MCP (Model Context Protocol) server usually wants to see it work in Claude before submitting it to the Connectors directory. Claude offers one way to test against the real client: add the server, by its URL, as a custom connector, meaning a connector that isn't taken from the directory. No separate staging environment exists for connectors, so this test runs in production.

The test predicts published behavior well because custom connectors and directory connectors share the same runtime. What works as a custom connector will work after publication, apart from features that read the directory listing and features that aren't available to every organization.

The shared runtime has exceptions in three areas: MCP Apps, file transfers, and skill scanning. Two of them affect how a test plan is written.

The first concerns views, the interface that a connector's MCP App shows inside Claude. A custom connector's views can lose some device features while under test, and the camera is one example. A developer whose view uses the camera should plan for its possible absence during this phase.

The second concerns files. Claude doesn't transfer files for a custom connector, so a custom-connector test says nothing about that part of the server. File transfers have to be tested with a connector added from the developer's own directory listing.

Take a server with a search tool, a view that photographs a receipt, and a file transfer. The custom connector exercises the search tool as users will reach it, may show the view without camera access, and cannot exercise the file transfer at all.